Salary, distance, remote or work from home, part time or full time, and date posted are the filters a job seeker can apply to shorten a list of openings inside Claude. The list itself starts from a job title or a location, which may be the area near the user. These search and filtering options belong to the ZipRecruiter plugin in the Claude marketplace.